# Code review: porting a skill download script to Claude Platform on AWS

A teammate has a curl script that fetches a skill version's zip archive through Download Skill Version Content, a beta endpoint of the Claude API. To move it to Claude Platform on AWS, they changed only the host:

```bash
curl https://aws-external-anthropic.$AWS_REGION.api.aws/v1/skills/$SKILL_ID/versions/$VERSION/content \
    -H 'anthropic-version: 2026-10-21' \
    -H "Authorization: Bearer $ANTHROPIC_API_KEY"
```

**Comment 1: the credentials belong to another platform.** A Bearer API key is how the Claude API example authenticates. Each platform has its own method: Claude Platform on AWS signs with AWS SigV4, Google Cloud (Anthropic managed) sends a gcloud access token as a Bearer token, and Microsoft Foundry uses an `api-key` header. Replace the `Authorization` line with `--aws-sigv4`, `--user` and the `x-amz-security-token` header.

**Comment 2: the workspace is missing.** The AWS example names the workspace in the `anthropic-workspace-id` header. Do not borrow the Google Cloud layout, where the project and workspace ID sit in the URL path.

**Comment 3: the version header can stay.** `anthropic-version` is one of three headers that the endpoint lists as optional. The others are `anthropic-workspace-id`, which is also a string, and `anthropic-beta`, which is an array of AnthropicBeta values.

Revised request:

```bash
curl https://aws-external-anthropic.$AWS_REGION.api.aws/v1/skills/$SKILL_ID/versions/$VERSION/content \
    -H 'anthropic-version: 2026-10-21' \
    --aws-sigv4 "aws:amz:$AWS_REGION:aws-external-anthropic" \
    --user "$AWS_ACCESS_KEY_ID:$AWS_SECRET_ACCESS_KEY" \
    -H "x-amz-security-token: $AWS_SESSION_TOKEN" \
    -H "anthropic-workspace-id: $ANTHROPIC_AWS_WORKSPACE_ID"
```

`$AWS_REGION` appears twice, once in the host name and once in the signing string.